**Disk or Console: where an MCP tunnel's two values live**

A hostname shaped like `abcd1234.tunnel.anthropic.com` and a string starting `eyJ...` are what a Docker Compose deployment of Claude Platform MCP tunnels (research preview) needs in its shell. Manual installers find them on the Claude Console's tunnel detail page, copying **Domain** and clicking the eye icon beside **Token**. Programmatic-access installers skip the copying and use `$(sudo cat data/tunnel-domain)` and `$(sudo cat data/tunnel-token)`. Either way, the values end up in `TUNNEL_DOMAIN` and `TUNNEL_TOKEN`.

```bash
# manual flow
export TUNNEL_DOMAIN=YOUR_TUNNEL_DOMAIN_HERE
export TUNNEL_TOKEN='eyJ...'
```